**How does the coding tool reach the meeting data?**

Before adding a tool that would bring her meeting history into Claude Code, Hana, who leads a small platform team, wants to understand the plumbing. Where does the plugin connect, and how does it sign in?

For the Circleback plugin, the marketplace listing answers both questions. The plugin connects to an MCP server, the service through which it reaches the Circleback data, and that server is hosted by Circleback. Authentication uses OAuth, a method of authorizing access to an account, and the listing describes this OAuth authentication as "secure." That word is the listing's own description. So Hana can tell her team the arrangement in one line: the Circleback plugin in Claude Code talks to Circleback's hosted MCP server, and it authenticates with OAuth. After that connection is made, questions about meeting data can be asked in natural language.